Which model should a new fishing-report summarizer start on, and how much might batching or caching really save? The two developers building it for a marina network each remember a different figure from something they once read.

Anthropic's Cost Optimization page settles both questions for the Claude API. It holds the current measured expectations for cost levers and the recommendation for which model to start with. Per-model figures change with each model release, so the page should be fetched before any number goes into their plan, together with the Pricing page for rates. Each figure they use gets a citation to the fetched page and a record of the fetch date. The measured expectations are directional, not guarantees, so the team still validates any change against its own quality checks.